Abo Fles (ابو فليس) is a plugin listed in the Claude marketplace on claude.com. Its listing says that the plugin picks the right Claude model and the right effort for every subagent, meaning each agent that a task starts to handle part of the work. The aim stated in the listing is that cheap jobs stop running on expensive settings.